**Briefing: the 10x Genomics Cloud extension for Claude**

10x Genomics Cloud is an extension listed in the Claude plugin marketplace, at claude.com/marketplace/plugins/10x-genomics-cloud. It shares its name with the service it connects to, the 10x Genomics Cloud platform. The listing sums up the extension in one line, "Interact with 10x Genomics Cloud platform", and offers an "Add to Claude" link.

**Purpose.** According to the listing, the extension enables Claude to interact with the 10x Genomics Cloud platform. The work it addresses is single-cell analysis, and the unit of that work is the pipeline, meaning an analysis that a user starts, follows and collects results from.

**Mode of use.** Users operate these pipelines directly through conversation with Claude. The listing names three kinds of control over single-cell analysis pipelines:

- Users can launch them.
- Users can monitor them.
- Users can manage them.

**Specific tasks.** Five tasks are listed for users of the extension:

1. They can execute Cell Ranger analysis, which is the one analysis the listing mentions by name.
2. They can upload data.
3. They can track pipeline progress.
4. They can retrieve results.
5. They can perform quality control checks.

Some of these tasks match the broader kinds of control closely. Executing Cell Ranger analysis is a case of launching a pipeline, and tracking pipeline progress is a case of monitoring one. Uploading data concerns what goes into an analysis, while retrieving results concerns what comes out of it.